The outcome loop in Claude Managed Agents (beta) has three steps: iterate, grade, revise. It starts once you define an outcome, a description of what "done" looks like paired with a rubric of criteria. The harness, not your client code, repeats the cycle. It stops under any one of three conditions. The artifact meets the rubric, the loop reaches `max_iterations` (default 3, maximum 20), or the work is interrupted. Meeting the rubric is therefore only one of the ways the loop can finish.